**I updated the child agent. Is the parent done too?**

*New to multi-agent setups in Claude Managed Agents. My "lead" agent lists a "researcher" agent whose model is about to be retired. I switched the researcher to a new model. Anything else?*

One step remains. Your update gave the researcher a new agent version, but the lead agent keeps the old version in its list. In Claude Managed Agents (beta), the fix has two steps in this order: update the listed agent, then update the agent that lists it so that its list references the new version.

If you skip the second step, creating a session with the lead agent returns a 400 error after the retirement. The lead also gets a new version, so move any version pins and scheduled deployments that use it.